Three practical questions come up when a life scientist works with AI. How can sensitive data be analyzed with AI help while the data itself stays unshared? How does one request an answer whose code, assumptions and sources are visible for checking? And once an entire workflow is delegated, how is the result tested for trustworthiness? Teaching these abilities is the stated aim of Claude Academy's AI Fluency for Scientists (beta).